Chats, uploaded files and projects from Claude Enterprise can be accessed programmatically. Anthropic groups these three items under the term conversation content, and the route to them is the Claude Compliance API. That same API underlies the 28 security and compliance integrations Anthropic announced for Claude, some of which were in preview or coming soon at the time of the announcement.